In-sandbox tool isolation belongs entirely to the team that hosts the sandbox in Claude Managed Agents (beta). Anthropic secures what it runs, namely session and work queue integrity, multitenant isolation and agent-context minimization, but its security boundary ends at the sandbox. Inside a self-hosted sandbox, tools execute with whatever permissions your process has, and any barrier between one execution and another is something you design and maintain yourself.